Blackthorn Forge MCP, Blackthorn's MCP server connecting Claude to Salesforce events, leaves Salesforce as the system of record, Blackthorn says. Reads and writes pass through standard Salesforce APIs into the Blackthorn-managed objects that a team already uses. Blackthorn adds that the setup involves no shadow database and no bulk copy of the team's CRM data.